**Which Terraform command removes just Anthropic's access and leaves the bucket?**

*Our account team confirmed Anthropic is finished with our Google Cloud bucket for Enterprise Frontier Safeguards. I don't want to destroy the whole stack.*

Use a targeted destroy. For customer-owned storage in Enterprise Frontier Safeguards (EFS, in beta), stop pipelines from applying the setup file, then target the five grant resources. Replace the `-var` values with those from your last apply:

```bash
terraform destroy \
  -target=google_storage_bucket_iam_member.object \
  -target=google_storage_bucket_iam_member.list \
  -target=google_storage_bucket_iam_member.bucket \
  -target=google_storage_bucket_iam_member.review_object \
  -target=google_storage_bucket_iam_member.review_bucket \
  -var "project_id=acme-claude-storage" \
  -var "project_number=123456789012" \
  -var "organization_id=8a3f2c1e-5b7d-4e9a-a1c6-2f4e8d0b7c35" \
  -var "bucket_name=acme-claude-retention" \
  -var "region=us-east5"
```

Read the plan before approving it. It must show no additions and no changes, and every resource marked for destruction must be a `google_storage_bucket_iam_member`.